The Messages API on Claude Platform has interleaved thinking on by default. The feature lets Claude reason about a tool result before its next call or answer, and it comes as part of adaptive thinking, the mode in which Claude determines when more thought is needed. Claude Opus 4.5 and Claude Haiku 4.5 are exceptions: they interleave only with the deprecated extended thinking and a beta.